Tomás is setting up an app that creates Zoom video sessions and later deletes their recordings. He has to decide which permissions to request, and he hopes one broad permission name will cover everything.

The Zoom plugin's Video SDK API reference (`video-sdk-api.md` in the `rest-api` skill) advises against guessing. It says scope names, meaning the names of the permissions a call needs, are defined per operation and frequently use granular scope names. Its endpoint tables list the method, path, summary and operation ID, but no scopes. The reference's instruction is: "Check the API Hub operation page for the exact scopes before implementation."

For Tomás this means looking up each call separately on the Zoom API Hub. He would check the operation page for `Createasession` (`POST /videosdk/sessions`) and the one for `recordingDelete` (`DELETE /videosdk/sessions/{sessionId}/recordings`), and note the scopes from each before writing code.